**Porting a shared quota helper to Claude: which two header names change?**

*We have one helper that reads our maximum requests and maximum tokens from OpenAI's `x-ratelimit-limit-*` headers. I assumed a compatible endpoint would send identical names.*

That assumption fails for both ceilings. When an OpenAI SDK client targets the Claude API through Anthropic's compatibility layer, neither `x-ratelimit-limit-requests` nor `x-ratelimit-limit-tokens` is returned. The values live under shorter names:

| OpenAI header | Where the Claude API puts the value |
| --- | --- |
| `x-ratelimit-limit-requests` | `x-ratelimit-requests` |
| `x-ratelimit-limit-tokens` | `x-ratelimit-tokens` |

Update the helper to read the right-hand names for Claude calls. The limits themselves follow Anthropic's standard limits for the `/v1/messages` endpoint.